Defining a Claude Managed Agents (beta) agent with a configured toolset in Rust calls for several types. `AgentCreateParams` describes the agent, `BetaManagedAgentsAgentToolset20260401Params` the toolset, and `BetaManagedAgentsAgentToolsetDefaultConfigParams` its defaults. `BetaManagedAgentsPermissionPolicy` sets the permission policy, while `BetaManagedAgentsWebFetchToolConfigParams` and `BetaManagedAgentsWebSearchToolConfigParams` configure the two web tools. Every one of them is imported from the same place, `anthropic::types::beta::agents`.

```rust
use anthropic::types::beta::agents::{AgentCreateParams, BetaManagedAgentsPermissionPolicy};
```